**`sched runs` on Docker Compose**

Under Docker Compose, `cma-server sched` with `runs` lists the open workflow runs of dynamic workflows (beta) on a self-hosted Claude Managed Agents server. The command reads `uname -m` to choose the `linux_amd64` binary for `x86_64` or the `linux_arm64` binary for `aarch64`. Run it from the directory that holds `docker-compose.yml`:

```bash
docker compose exec cma-server sh -ec '
  case "$(uname -m)" in x86_64) plat=linux_amd64 ;; aarch64) plat=linux_arm64 ;; esac
  exec "/opt/cma-server/bin/$plat/cma-server" sched -config /etc/cma-server/config.yaml runs'
```